**What exactly can the Anthropic SDK translate from MCP for me? Just tool definitions?**

Tools are one of four conversions. The client-side MCP helpers in the Anthropic SDK, meant for apps that run their own Model Context Protocol (MCP) client, cover these cases (Python names shown):

1. MCP tools become Claude API tools for the SDK's tool runner, which handles tool execution automatically: `async_mcp_tool(tool, mcp_client)`.
2. MCP prompt messages become Claude API message format: `mcp_message(message)`.
3. An MCP resource becomes a Claude API content block: `mcp_resource_to_content(resource)`.
4. An MCP resource becomes a file object for upload: `mcp_resource_to_file(resource)`.

A resource therefore has two possible destinations, depending on whether you want it inside a message or uploaded as a file.